`$client->beta->environments->create` is the Anthropic PHP SDK method that creates a Claude Managed Agents environment. It takes a `name` and a `config` array. The example below sets the type to `cloud` and networking to `limited`, with package managers and MCP servers allowed. The returned object's `id` begins with `env_`.

```php
$environment = $client->beta->environments->create(
    name: 'my-dev-env',
    config: ['type' => 'cloud', 'networking' => ['type' => 'limited', 'allow_package_managers' => true, 'allow_mcp_servers' => true]],
);
echo "Environment ID: {$environment->id}\n"; // env_...
```